Nadia runs a newsletter publishing site. She copied Anthropic's Python tutorial client for async tools to try deploying a branch while an agent drafts a release note. Her test compares the printed output with a saved copy, and it fails on the second run although nothing changed.

That variation is expected. Async tools, part of Claude Managed Agents (beta, header `managed-agents-2026-04-01`), let a slow custom tool run in the background while the client keeps messaging the agent. The client prints the text of every agent message in its event loop:

```python
case "agent.message":
    for block in event.content:
        if block.type == "text":
            print(block.text)
```

Those messages usually hold the release note draft and the outcome of the deploy, but their wording and order differ from run to run. Nadia should drop the exact comparison and check the final line instead: `Session idle: end_turn` shows that the turn is over.